**Q: Wrote `boot_option` to NVS with `set_blob`. UIFlow now boot-loops. Why?**

The entry has the wrong type. According to the m5-onboard skill in Anthropic's cwc-makers plugin, NVS writes such as the `boot_option` setter in `install_apps.py` must use `set_str`, not `set_blob`. UIFlow's startup code reads the value with `nvs.get_str()`, and ESP-IDF tags blob entries and string entries separately. A blob-tagged key therefore returns `ESP_ERR_NVS_NOT_FOUND` to `get_str`, and the device boot-loops.

Since your earlier attempt wrote a blob, remove it first:

```
nvs.erase_key(name)
```

After the key is erased, write the value again with `set_str`.